Where a Kubernetes cluster blocks outbound traffic by default, an operator of the Claude Enterprise MCP tunnel Helm chart has rules of their own to write for the pods other than the tunnel pods. Allow DNS and the Kubernetes API server for both groups. One group also needs a way out through the forward proxy or to `api.anthropic.com` on port 443: the pods whose `app.kubernetes.io/component` label is `setup`. The other group carries the value `cert-renew`.